`results_streaming` in the Claude Ruby SDK makes no promise about the sequence of the entries it yields for a Message Batch. They may come in a different order from the one in which the requests were submitted. What links an entry to its request is `custom_id`, set on each request hash at creation and read back as `entry.custom_id`. A hash keyed on it allows lookup by name:

```ruby
results = {}
client.messages.batches.results_streaming(batch.id).each do |entry|
  results[entry.custom_id] = entry.result
end
results["request-1"]
```